Mid-review redirect URI rules for a Sign in with Claude OAuth app (beta) have three parts. Every redirect URI change requires the homepage to be on a proven domain, one whose control you've shown through a DNS TXT record. Each new URI must be on a proven domain as well, unless it's local (`localhost`, `127.0.0.1`, or `[::1]`). URIs that are already registered require no proof.